**Q: I have one afternoon to improve tool calling in my Claude API app. Where does the effort pay off most?**

Spend it on each tool's `description`. An extremely detailed description is the most important factor in tool performance. Check every definition in the `tools` parameter against four points:

1. What the tool does
2. When it should be used, and when it shouldn't
3. What each parameter means and how it affects the tool's behavior
4. Important caveats or limitations

Take a `get_stock_price` tool. A good description says that the ticker must be valid on a major US exchange such as NYSE or NASDAQ, that the result is the latest trade price in USD, that the tool is for questions about a specific stock's current price, and that it gives no other information about the company.